**Q: I've got a layout glitch that only shows on my actual iPad, never in the simulator. I love working with Claude in the desktop app, so how do I get its help with this one?**

You operate the iPad, and Claude works from what you report. Claude in Claude Code Desktop can't control a physical iPhone or iPad, because its iOS Simulator pane (in public beta on macOS) handles simulated devices only. Run the app on your iPad from Xcode yourself and go to the screen with the glitch. Then either describe what you see in the conversation or attach a screenshot of it. That description or image is what Claude uses to work on the problem.